The director of a small literacy nonprofit always learns about federal funding once the clock is already running, then scrambles to assemble an application. She wants to know where to search and how to hear earlier.

The grant-rfp-writer skill in Anthropic's Small Business plugin answers both questions in its reference file `opportunity_sources.md`. For searching, it lists Grants.gov, which carries federal discretionary grants and can be filtered by eligibility category, CFDA or Assistance Listing number, and agency.

For hearing earlier, it points to agency grant pages and forecasts. The file says many agencies publish a forecast months before the notice. It rates that lead time as worth more than anything else on its list, "because it is the only way to prepare rather than react." The director would use Grants.gov filters to search and read the forecasts of relevant agencies to start preparing ahead.